**Session builder, Java, Managed Agents: what can I hand to the agent setting?**

There are two accepted forms when you build a Claude Managed Agents session with the Anthropic Java SDK. The short one passes the ID of an agent you created earlier:

```java
.agent(agent.id())
```

The other is a typed object, constructed with `BetaManagedAgentsAgentParams.builder()...build()`. That class is imported from the sessions package:

```java
import com.anthropic.models.beta.sessions.BetaManagedAgentsAgentParams;
```

Whichever you choose, the agent has to exist already, because a session cannot start without one. Create it first with `client.beta().agents().create()`, store its ID, and use that ID in your `client.beta().sessions().create` calls. These bindings are in the SDK's beta namespace.